**"Classification consistency" showed up in our Claude ticket routing plan. Isn't that just another word for accuracy?**

No. Routing accuracy asks whether a ticket reached the right team on the first try. Classification consistency asks whether Claude classifies similar tickets the same way over time, which is crucial for keeping the routing reliable.

To measure it, assemble a set of standardized inputs and run the model on that set periodically, not just once. Compare the classifications across runs and aim for a consistency rate of 95 percent or higher. If a standardized password reset ticket is labeled as account management in one run and as a technical issue in a later one, that change counts against the rate.